**Q: How do I run ticket triage in Anthropic's customer-support plugin? Does the input need a special format?**

Type the skill's slash command followed by the issue. The usage line for the ticket-triage skill is:

```
/ticket-triage <ticket text, customer message, or issue description>
```

The argument can be the text of the ticket, the customer's own message, or your description of the problem. The skill's examples include both a quoted customer message and a paraphrase written by a support agent:

```
/ticket-triage "I was charged twice for my subscription this month"
/ticket-triage Customer says their dashboard has been showing a blank page since this morning
```

The customer-support plugin that contains the skill is in Anthropic's GitHub repository anthropics/knowledge-work-plugins.